An assistant secretary is about to draft his first board consent and does not want every citation marked as unchecked. He wonders what to set up beforehand.

He needs to connect a research tool. The cold-start-interview skill in the corporate-legal plugin, part of Anthropic's claude-for-legal repository, tells Claude to raise this near the end of setup, before showing the active modules. The scripted prompt begins: "Before your first diligence extraction or consent: connect a research tool. Without one, I'll flag every citation as unverified — with one, I verify them against a current database."

The steps depend on where he works. In Cowork, he opens Settings → Connectors. In Claude Code, he authorizes the tool when a skill prompts him. Doing this before the first consent or diligence extraction means citations are verified against a current database instead of all being flagged as unverified.